**Getting complete request and response bodies from Claude Desktop on 3P**

Complete inference bodies reach your OpenTelemetry collector only if the content length limit in Claude Desktop on third-party (3P) is large enough. Prepare the receiving side first. Give the collector a request size limit a few times your longest body: several bodies can share an export request, the collector measures bytes, and one character can take more than one byte. Verify too that the backend allows attribute values that long. Then review the events marked `body_truncated` = `"true"` for the highest `body_length`. If it were 240,000, a slightly higher value goes in `otlpAttrMaxChars`:

```json
{
  "otlpAttrMaxChars": 250000
}
```